`review.yml` is the GitHub Actions workflow for the pull request review crew, a quickstart in the `pr-review-crew/` folder of the anthropics/claude-quickstarts repository. The crew is a group of Claude agents that reviews each pull request ready for review. The workflow defines five jobs, named crew, write, recount, dismiss and queue. The crew's CI README recommends trying it on a scratch repository first.